Querying alerts, exploring lineage, creating monitors and evaluating AI agent performance across an entire data stack are the tasks that one Claude marketplace listing says its server supports. Claude reaches them through direct access to the user's own data & AI observability platform. The integration making this claim is the Monte Carlo MCP server, a Model Context Protocol server listed at claude.com/marketplace/plugins/monte-carlo.